**Taking a Google host out from under a credential (Claude Tag)**

Before a Google host is allowed without a credential, no connection or connector in the channel should still cover it. An exact entry is removed; a covering wildcard like `*.googleapis.com` is swapped for the specific hosts that need the Google Cloud identity; a connection that would be left with no hosts is removed entirely. These edits are made under **Allowed hosts** in the **Edit connection** dialog. Weigh the risk beforehand: a shared host whose paths don't name the organization's bucket or project then lets Claude send data to other Google customers' projects.